`mcpb init` and `mcpb validate` are two commands that the build-mcpb skill (mcp-server-dev plugin) uses on the manifest of an MCPB, a local MCP server bundled with its runtime. `init` creates the manifest interactively the first time. `validate` checks it against the schema, and the skill runs it before `pack`.

```bash
# Interactive manifest creation (first time)
npx @anthropic-ai/mcpb init

# Validate manifest against schema, then pack
npx @anthropic-ai/mcpb validate
npx @anthropic-ai/mcpb pack
```